**Q: I'm new to the litigation plugin in Claude for Legal and a bit lost. How do I take a single matter from opening to closing, and can I see all my matters at once?**

The litigation-legal plugin in Anthropic's Claude for Legal repository has a command for each stage:

- `/litigation-legal:matter-intake` takes in a new matter and writes `matter.md` and the history.
- `/litigation-legal:matter-briefing` gives a deep briefing on one matter for a call.
- `/litigation-legal:matter-update` appends a dated event to a matter's history.
- `/litigation-legal:matter-close` closes the matter by archiving it and retaining the record.

For the view across matters, use `/litigation-legal:portfolio-status`. It produces a portfolio rollup showing risk, deadlines and stale matters. All of these outputs are drafts for attorney review.